**`/gateway-sign-in/callback` in Claude Code**

`/gateway-sign-in/callback` is the address an admin registers to enable identity provider sign-in for an Amazon Bedrock proxy. Claude Code 2.1.336 (December 3, 2026) added this sign-in for Enterprise Admin Console organizations, meaning organizations managed in Anthropic's Enterprise Admin Console. Once the admin has registered the address, the user starts the sign-in from Claude Code with this command:

```
/login
```